**Quick one: for Claude Models on Google Cloud (Anthropic managed), what extra do PHP, Ruby and Rust need beyond the normal Anthropic SDK?**

PHP and Ruby each add a Google authentication library next to the SDK, and Rust turns on a feature flag.

PHP installs with `composer require anthropic-ai/sdk google/auth`:

```php
use Anthropic\GoogleCloud\Client;

$client = new Client();
```

Ruby installs with `gem install anthropic googleauth`:

```ruby
client = Anthropic::GoogleCloudClient.new
```

Rust installs with `cargo add anthropic --features google-cloud`:

```rust
let client = anthropic::platforms::google_cloud::Client::from_env()?;
```

All three clients are in beta, and the latest release of each SDK is the one to install. The auth library is named `google/auth` for Composer and `googleauth` for RubyGems.